**Typewriter-style output from Claude in a command-line tool**

*My Python CLI sits silent and then dumps Claude's entire answer at once. I want the words to show up progressively. What's the pattern?*

Stream the response with the Anthropic Python SDK's `client.messages.stream()` helper and loop over `stream.text_stream`, which yields the response text piece by piece as it is generated:

```python
with client.messages.stream(
    model="claude-opus-5-6",
    max_tokens=64000,
    messages=[{"role": "user", "content": "Explain how tides work"}]
) as stream:
    for text in stream.text_stream:
        print(text, end="", flush=True)
```

The two `print` arguments matter. `end=""` stops Python from adding a newline after every piece, and `flush=True` writes each piece to the terminal immediately. The loop belongs inside the `with` block. If the tool should also show thinking, iterate the stream's events with `for event in stream:` and branch on their types.